A platform engineer at a game studio has spent an afternoon auditing who holds which rights on the studio's GitHub organization. The Claude GitHub App refuses to link to the studio's Claude organization, and he assumes that somebody's permissions are wrong.

He is searching in the wrong place. The studio has zero data retention (ZDR) enabled for Claude Code, and the failure comes from ZDR itself, with GitHub permissions playing no part. To link the app, Anthropic has to store the organization's GitHub connection, and ZDR doesn't allow that storage. Because the obstacle is the stored connection, editing roles or app permissions on GitHub has no effect, and neither does disconnecting and reconnecting. He can close the permissions audit. Should the studio need the link, its Anthropic account team is the party to talk to about the ZDR configuration.